**Model-graded pointwise rubric**

A model-graded pointwise rubric is an eval grader made of a second Claude call. The call reads the input, a single output and a rubric, then returns a score with a short explanation. It fits when no baseline exists for comparison, or when an absolute per-case number is wanted rather than a win rate. Typical targets are open-ended outputs such as summaries, explanations and drafted emails, which have clear quality criteria but no single correct answer.